**Q: My MCP App sends Claude long, padded tables with `app.sendMessage`. Is there a size cap, and can I get around it by splitting the text into several blocks?**

There is a cap, and splitting doesn't help. Send at most 8,000 characters, counted across all blocks, plus one for each block after the first. Two `text` blocks of 4,000 characters each count as 8,001, which is over the limit.

Your padding matters as well. Use at most three consecutive line breaks and at most 64 consecutive spaces or tabs. Claude can refuse a message that breaks any of these length or character rules, so trim the text and collapse long runs of whitespace before you call `app.sendMessage`.